**Claude Sonnet 5.6 and the two-prefix group**

Claude Sonnet 5.6 (`anthropic.claude-sonnet-5-6`) takes two inference profile prefixes on Amazon Bedrock, `global` and `us`. It does not take `eu`, `jp` or `au`. Four other models have the same pattern: Claude Opus 5.6 (`anthropic.claude-opus-5-6`), Claude Fable 5.1 (`anthropic.claude-fable-5-1`), Claude Fable 5 (`anthropic.claude-fable-5`) and Claude Mythos 5.1 (`anthropic.claude-mythos-5-1`), which has limited availability. The prefix goes before the base ID and sets where AWS routes the request, as in `us.anthropic.claude-sonnet-5-6`.